Puzzled, a student contributor stares at an empty terminal. He wrote fake versions of the download tools that print their arguments to stderr, ran the claude-agent-sdk-python download script, and saw nothing.

The `verify` skill explains why: `run_command()` captures the child's output, so whatever a stub prints to stderr is swallowed. Stubs must log to a `$MARKER` file. In the skill's harness, the stub `curl` logs its arguments, writes `CURL_BODY` (or a default script) to the file given with `-o`, and exits with `CURL_EXIT`, which defaults to 0:

```bash
#!/bin/bash
out=""; prev=""; for a in "$@"; do [ "$prev" = "-o" ] && out="$a"; prev="$a"; done
echo "[stub curl] argv: $*" >> "$MARKER"
[ -n "$out" ] && printf '%b' "${CURL_BODY:-#!/bin/bash\necho hi\n}" > "$out"
exit ${CURL_EXIT:-0}
```

The stub `bash` only logs its arguments:

```bash
#!/bin/bash
{ echo "[stub bash] argc=$#"; for a in "$@"; do echo "    <$a>"; done; } >> "$MARKER"
```